**Q: The thinking text I get back from the Claude Messages API is short, but my output token count is large. Can I see how much went to reasoning, and do I add that on top for billing?**

Look at `usage.output_tokens_details`, a read-only breakdown of output tokens meant for observability (it can be null). Its `thinking_tokens` field shows how many of the billed output tokens went to internal reasoning, which may have been summarized before being returned to you. The count reflects the raw reasoning, not the possibly shorter summarized text.

Don't add it on top. `usage.output_tokens` is the inclusive, authoritative total used for billing, and `thinking_tokens` is never larger than it. Subtracting `thinking_tokens` from `output_tokens` approximates the non-reasoning output.